The build for a fitness-coaching backend fails with "cannot find symbol" on four class names. A teammate wrote the code that shows Claude's workout advice live using a plain text editor, and nobody remembers which packages the types live in.

Streaming in the Anthropic Java SDK draws on three packages and four imports:

```java
import com.anthropic.core.http.StreamResponse;
import com.anthropic.helpers.MessageAccumulator;
import com.anthropic.models.messages.Message;
import com.anthropic.models.messages.RawMessageStreamEvent;
```

`StreamResponse` is what `client.messages().createStreaming(params)` returns, and it sits under `core.http`. `RawMessageStreamEvent` is the type of each event in that stream. `MessageAccumulator`, found under `helpers`, builds the final message from the events. `Message` is the result that `accumulator.message()` returns once the stream has been read to its end; calling it earlier throws. Both `Message` and `RawMessageStreamEvent` share the `com.anthropic.models.messages` package. When streaming goes through `client.beta().messages()`, the accumulator to use is `BetaMessageAccumulator`.